`BetaTunnelCertificate` is the object that the Get Tunnel Certificate endpoint of the Claude Tunnels API returns. It represents a CA certificate attached to a tunnel. You receive one by calling `GET /v1/tunnels/{tunnel_id}/certificates/{certificate_id}` with the tunnel's ID and the certificate's ID. The Tunnels API is in research preview, requires the `anthropic-beta: mcp-tunnels-2026-06-22` header, and may change without a deprecation period.